Before a manually implemented backend can reach the media WebSocket of Zoom Realtime Media Streams (RTMS), it must handshake on the signaling WebSocket. The zoom-rtms skill (partner-built Zoom plugin, anthropics/knowledge-work-plugins) reads `server_urls` from the webhook payload, opens the socket, and sends `msg_type: 1`, `protocol_version: 1`, `meeting_uuid`, `rtms_stream_id`, `signature` and `media_type`. A Video SDK session ID also travels in `meeting_uuid`. The skill's function for this is `connectToRTMS`, where `generateSignature` computes the HMAC-SHA256 signature.

```javascript
function connectToRTMS(payload) {
  const { server_urls, rtms_stream_id } = payload;
  const idValue = payload.meeting_uuid || payload.session_id;
  const signature = generateSignature(CLIENT_ID, idValue, rtms_stream_id, CLIENT_SECRET);

  const signalingWs = new WebSocket(server_urls);

  signalingWs.on('open', () => {
    signalingWs.send(JSON.stringify({
      msg_type: 1,
      protocol_version: 1,
      meeting_uuid: idValue,
      rtms_stream_id,
      signature,
      media_type: 9
    }));
  });

  // ... handle responses, connect to media WebSocket
}
```